**Q: We want to add a fifth plugin to our team's bundle. How does it reach people who already installed the bundle?**

A bundle in Claude Code is a plugin whose `dependencies` array lists a curated set of other plugins. To extend it, publish a new version of the bundle with the extra dependency in that array.

When your marketplace doesn't auto-update by default, users can turn on auto-update for it. The next auto-update then moves the bundle to the new version and installs the added dependency. Check versions first, because that install requires Claude Code v2.1.319 or later. Users who don't turn on auto-update can update manually instead, with `claude plugin update` for the bundle followed by `/reload-plugins`.